"Plan a year-end campaign with Claude" is an example in the Claude for nonprofits collection on Claude Academy. Its subject is an operations lead at an organization that has no marketing staff and who has a year-end campaign to plan. The time available frames the example, which is introduced as "A year-end campaign on five hours a week."